HIPAA-ready organizations on Claude Enterprise begin without the one-page review of security settings switched on. According to Anthropic's entry in the Claude changelog announcing general availability, the default for these organizations is off. The feature in question is Security Center, which lists security controls with their current values and, where one configuration is clearly better, recommended values.